**Two layers of REVIEW.md in anthropic-sdk-typescript, compared**

The code review instructions of the anthropics/anthropic-sdk-typescript repository, kept in REVIEW.md, come in a general layer and a layer headed "This repository's own rules". Each has a list of things to report as Important, alongside functional bugs, and a list of things not to report.

| | General layer | "This repository's own rules" |
|---|---|---|
| Origin | Written by the generator | The one part the generator does not write |
| Where a change goes | In the generator | In REVIEW.md, under this heading |
| An item not to report | What an application can do to its own process, credentials or telemetry | A plain cast of a middleware's `ctx.options.body` to its generated type, with no runtime check |

The repository's own layer governs hand-written code, and many of its Important findings name specific paths or identifiers. It flags a local copy of `promiseWithResolvers` from `src/internal/utils/promise.ts`, or of the `Simplify` type from `src/lib/internal/types.ts`. Within `src/` or `packages/*/src/`, it flags a non-null `!` on `Map.get()` and says to handle the missing key instead. Putting `constructor.name` of an SDK class in a header, log or error is reported because bundlers rename classes.

Two naming rules also sit in this layer. A public `AbortSignal` parameter or option is reported unless it is named `signal`. A multi-word value in a hand-written string literal union is reported unless it is `snake_case`, with exceptions for `x-stainless-helper` tags, unions of method names and names an outside standard sets.